Fallback credit refunds the prompt-cache cost of switching models, which matters when a request that Claude Fable 5.2 refused is retried on another model. The refusal itself follows separate rules. When it arrives before any output, its refusal category determines whether it is billed. Rate limits make no such distinction: the refused request counts against them whether or not it is billed.